Sam, a data engineer, has been asked to feed Claude Enterprise numbers into the company's dashboards instead of copying them from the admin screens. He needs adoption figures, cost per model, a way to handle personal spending caps and a live feed of agentic activity.

Four interfaces divide that work. The Analytics API supplies engagement, adoption and cost data. Only the organization's Primary Owner can turn it on and create the key, so Sam has to ask that person first. The Usage and Cost Analytics API reports token usage and cost by model and other dimensions. The Spend Limits API handles individual spend limits and spend limit increase requests, which members send when they reach a limit. OpenTelemetry streams Claude Cowork events into observability tools the company already runs, including the model, token counts, estimated cost and duration of each request in a Cowork session.